Raising a setting from 600 to 3,600 seconds changed nothing for a theater's playbill-writing tool. It trades an identity provider's JWT for temporary Claude API access, and that access still ends after eight minutes.

Workload Identity Federation takes the smaller of two numbers as the minted Anthropic token's lifetime. One is the federation rule's `token_lifetime_seconds`, which defaults to 3,600 seconds. The other is twice the remaining lifetime of the JWT that was presented. This tool's JWT has 240 seconds left at exchange time, so the token lasts 480 seconds, and no higher `token_lifetime_seconds` can push past that. The bound keeps an Anthropic token from outliving its upstream identity by more than a small margin. A floor also applies: the result is never under 60 seconds, so a JWT with 20 seconds left yields 60. Presenting a JWT with more life remaining raises the second number.